The broker flow in Claude Desktop on 3P (third-party) with Microsoft Foundry, selected by setting `inferenceFoundryAuthFlow` to `broker`, signs users in through the operating system's native Microsoft identity broker. It needs two things under **Authentication** on the Entra ID app registration. **Allow public client flows** must be enabled, and the platform's broker redirect URI must be added under **Mobile and desktop applications**.